`client.protocol_version` is an attribute of `Client` in the Model Context Protocol (MCP) Python SDK, version 2.4.0 or higher. Once the client has connected, it holds the protocol version that the client and the MCP server agreed on. The Python "Build an MCP client" tutorial prints the value at the end of its `connect_to_server` method, together with the names of the tools that the server offers:

```python
response = await self.client.list_tools()
print(
    f"\nConnected over protocol {self.client.protocol_version} with tools:",
    [tool.name for tool in response.tools],
)
```